A tech lead is reviewing a junior colleague's plan for letting customers join Zoom support calls from the company's web and mobile apps. The join step includes calls that manage Zoom resources, with no stated purpose, and the plan postpones checking what each platform's SDK allows until the final week.

Both choices match common mistakes named by the `/build-zoom-meeting-app` skill in the partner-built Zoom plugin for Claude. One is "Mixing resource-management APIs into the core join flow without reason." The other is "Skipping platform-specific SDK constraints until too late."

The skill's workflow orders the work differently. Claude pulls in the relevant platform references at step three, right after routing actual Zoom meetings to the Meeting SDK, and adds the REST API at step four only for meeting creation, resource management or reporting. The lead can ask for a reason behind each management call in the join step and move the platform check forward.